**Mapping MCP sampling tool choice onto the Gemini API**

An MCP (Model Context Protocol) client that fulfils sampling requests through the Gemini API has to translate the server's tool choice into one of Gemini's function calling modes. For the Gemini mode `ANY`, SEP-1577 ("Sampling With Tools", created 2025-09-30, Final and kept for historical reference rather than as the current specification) named the expected equivalent: the `"required"` value of `mode` in `ToolChoice`, passed as the `toolChoice` param of `sampling/createMessage`.

```typescript
interface ToolChoice {
  mode?: "auto" | "required" | "none"; // Gemini's ANY should match "required"
}
```